**Got this back from the Compliance API. Was anything removed, and what key does it want?**

```text
The project's organization has compliance settings under which only an API key created in that organization can delete this kind of project. Nothing was deleted.
```

That is the project delete's wording for a 403 `permission_error` whose `error.details.error_code` is `organization_requires_own_api_key`. As the message says, nothing was deleted. The response applies to projects in the new projects experience and to their files. The cause is the compliance settings of the project's organization, under which only an API key created in that organization can delete that kind of project. Your key's scopes are not the obstacle. Send the request again with a Compliance Access Key that covers only the project's organization.